After an automated tuning run, a developer's invoice-extraction pipeline shows a cheaper setup that passes a couple more test cases. It's unclear whether that is a real improvement or luck. When using the Claude API skill's search command in Claude Code, two settings decide whether the answer can be trusted:

```text
/claude-api hillclimb
```

First, hold out a split of the evaluation that the search never reads. The search judges adoption on that split, which catches a change that fits only the tasks it saw. In Anthropic's tau2-bench retail tests on earlier models, this confirmation caught the prompt edits.

Second, repeat the baseline before the first change. Identical runs of one starting configuration differed by several tasks in those measurements. The repeats give the adoption gate, the check on whether a change is kept, a noise bar. A gain of two invoices could fall within that spread.